Dr. Okafor leads a materials lab at a company on Claude Enterprise. Her postdocs report that their research app no longer receives the add-ons the company distributes, or the skills that used to come over from claude.ai. Nobody in the lab changed anything.

The app is the Claude Science desktop app, and the likely cause is an organization-wide setting. When a Team or Enterprise organization turns plugins and skills off for everyone, Claude Science stops getting the organization's plugins and the skills from claude.ai. The same switch also affects claude.ai, Cowork, the **Code** tab of Claude Desktop and the Claude Code command line, so colleagues outside the lab may notice missing plugins too.

She can ask an Owner to open **Policy** in **Organization settings** and check the switch for plugins and skills. Turning it on again re-enables them.